"Anything to do with remembering gets the memory flag," reads a comment in the HTTP layer of a veterinary appointment assistant. The developer who wrote it is now connecting the agent's stored memory to a new agent run and wonders whether the rule still applies.

It does not. In Claude Managed Agents, which is in beta, the header follows the endpoint being called, and the involvement of memory is irrelevant. A session is one run that references a saved agent configuration. Attaching a memory store to a session counts as a session call, so it uses `managed-agents-2026-04-01`. Only requests to the memory store endpoints themselves use `agent-memory-2026-07-22`.

The comment should be rewritten around endpoints. One warning belongs beside it: covering both cases by sending both headers backfires, since a memory store request with both returns a 400. The Anthropic SDK makes this choice automatically on `client.beta.sessions.*` and `client.beta.memory_stores.*`.